**Starting the Claude Code process with your own function**

An app that wants to launch the Claude Code process itself supplies a function to the TypeScript Agent SDK. That function is handed a command, its arguments, an optional working directory, the environment and an `AbortSignal`. The process object needs a writable `stdin`, a readable `stdout`, read-only `killed` and `exitCode` values, `kill(signal)`, and `on`/`once`/`off` listeners for `"exit"` and `"error"`, all of which a `ChildProcess` has. The input type is `SpawnOptions`, the process interface is `SpawnedProcess`, and the option is `spawnClaudeCodeProcess`.

```typescript
import { spawn } from "node:child_process";

function start({ command, args, cwd, env, signal }: SpawnOptions): SpawnedProcess {
  return spawn(command, args, { cwd, env, signal });
}
```